Twice a year the clocks change, and a recurring agent in Claude Managed Agents (beta) follows whatever the local clock shows. An 8:00 PM job written as `"0 20 * * *"` for `America/New_York` keeps its evening slot whether EST or EDT applies. A job at an hour that vanishes in spring (2 AM, for example) gets no trigger that day, while one at a time repeated in fall runs two times. All three outcomes come from literal wall-clock matching, which scheduled deployments apply in the IANA zone given as `timezone`.